Exposing an internal search server to Claude through an MCP tunnel (research preview on Claude Platform) takes one line in the Helm values, such as `search: http://search-mcp.internal:8080`; for the sample server the line is `echo: http://hello-mcp:9000`. Check the cluster's addressing when the target is an in-cluster Service. Certain managed Kubernetes distributions put Service IPs outside the standard private ranges, which calls for `gateway.config.upstream.allowed_ips`. The route lines themselves belong under `gateway.config.routes`.